To name a region and a Google Cloud project directly in JavaScript or TypeScript code when calling Claude via Google Vertex AI, pass both values to the client constructor: `new AnthropicVertex({ region: 'global', projectId: 'my-project-id' })`. This call contains no authentication option, because the default Google Cloud authentication flow is applied automatically. The `region` and `projectId` options belong to the `AnthropicVertex` class in `@anthropic-ai/vertex-sdk`.